**Q: Under Anthropic's AI-native SDLC playbook, humans still review some code before deployment, right? Just not all of it?**

That's right. In the traditional software development lifecycle (SDLC), humans review every line of code, and governance occurs in review cycles, often inconsistently. The playbook's Deploy stage uses layers of agentic review in place of that line-by-line reading and reserves human review for regulated and critical code. Governance changes its timing as well: it is enforced as the AI acts, with hooks serving as approval gates. The artifact committed for review is the PR with its review findings, and a merged PR triggers the pipeline.